# Briefing: Which Interview Answers Feed Which privacy-legal Skills

**Subject.** The cold-start-interview skill of the privacy-legal plugin, part of Anthropic's claude-for-legal GitHub repository, records answers that other skills in the plugin read later. This briefing traces three of those links.

**House style.** Part 3 of the interview takes 1-2 minutes and is called "House style". Its two topics are privacy impact assessments (PIAs) and data subject access requests (DSARs), and each topic feeds its own skill.

**`/pia-generation`.** The team's trigger, format, depth and sign-off become the default template for every PIA this skill drafts. To establish them, the interview asks whether a PIA is triggered by every new feature or only by certain categories, whether a good one runs "two pages or twenty", and whether sign-off belongs to the user alone or to a review committee.

**`/dsar-response`.** The interview asks about request volume, about who handles requests (the user, or a support team with a runbook), and about the systems a DSAR touches. Three inputs have named effects:

- The systems list drives the locate step.
- The handler decides who receives the runbook.
- The SLA drives the calculation of deadlines.

**`/policy-monitor`.** This skill depends on two locations. One is the folder or shared drive holding completed PIAs, data processing agreement (DPA) reviews and triage results, which the skill crawls to detect when practice has drifted ahead of the written policy. The other is the privacy policy document itself, which must be readable so that edits can be suggested once drift is found.